`Anthropic.Bedrock`, `Anthropic.Vertex`, `Anthropic.Foundry`, `Anthropic.Aws`, `Anthropic.GoogleCloud` and `Anthropic.Mcp` are C# packages whose version 1.0.0 needs version 13.0.0 of the `Anthropic` SDK package. A project moving to Claude API version `2026-10-21` through `Anthropic` 13.0.0 should raise whichever of the six it uses to 1.0.0 in that upgrade. Earlier versions install beside 13.0.0, yet they can fail when the code runs. For Amazon Bedrock calls to Claude 4.6 or lower models, keep the current SDK version.